**Q: What beginner mix-ups does the Zoom plugin's `start` skill guard against?**

Two are singled out. The `start` skill, the default entry point of the partner-built Zoom plugin for Claude in anthropics/knowledge-work-plugins, aims to prevent common early mistakes in Zoom integrations, and it names "Meeting SDK vs Video SDK and REST API vs MCP confusion" as the ones it especially targets. The first mistake is mixing up two separate Zoom SDKs, the Meeting SDK and the Video SDK. The second is confusing Zoom's REST API with MCP. The plugin keeps a separate reference for each of the four: `meeting-sdk`, `video-sdk`, `rest-api` and `zoom-mcp`.